Writing a file and reading a file through Zoom's MCP tools call for separate permissions on the access token. The Zoom plugin for Claude, in the anthropics/knowledge-work-plugins repository, says in its troubleshooting guide that the write-side scope is `docs:write:import` and the read-side scope is `docs:read:export`. The former is what `create_file_with_content` needs, and the latter is what `get_file_content` needs.